The `workflows` setting lets a Claude Managed Agents (beta) agent start workflow runs, and its companion `subagents.inline_agents` lets the agent define subagents itself. Both default to enabled when an update moving the agent from `coordinator` to `multiagent_20261001` omits them. This block keeps runs off and leaves inline agents on:

```json
{
  "multiagent": {
    "type": "multiagent_20261001",
    "subagents": {
      "type": "enabled",
      "predefined_agents": [
        { "type": "agent", "id": "agent_01J8XkN5uT3vHpLqRfWdY2" }
      ]
    },
    "workflows": { "type": "disabled" }
  }
}
```

The type isn't available on Amazon Bedrock.